**Q: Before I add a new Claude capability to our Microsoft Foundry app, what do I look up to be sure Legacy ZDR still holds for it?**

Assuming Anthropic has enabled legacy zero data retention (Legacy ZDR) for your Azure subscription, make three lookups:

1. **Eligibility.** Find the feature in Anthropic's feature eligibility table. Legacy ZDR covers the features that the table marks as eligible.
2. **Availability.** Check the feature support list for Claude in Microsoft Foundry to see whether Foundry offers that feature.
3. **Exclusions.** Read Anthropic's list of what Legacy ZDR does not cover, and confirm that your use isn't on it.

Model choice is a separate matter. Covered Models require 30-day retention unless you qualify for zero data retention with them, which your Anthropic account team can confirm.